**Q: What if my problem is with the person in charge? I disagree with a call my MCP working group lead made. And what happens when the top people disagree with each other?**

In the Model Context Protocol (MCP) project, a disagreement with a WG Lead (working group lead) goes first to a Core Maintainer and second to a Lead Maintainer, with a response time of 7 business days. The same path and timing apply to a disagreement with an IG Facilitator (interest group facilitator) or with a Maintainer's decision.

When Core Maintainers disagree among themselves, the matter goes to a Lead Maintainer. That path has no second escalation, and its response time is 10 business days.